**A broad question gets no close-up**

"What is on the screen?" may not lead Claude to look closer, while "What does the status bar at the bottom say?" points at a specific element. Narrowing the question to a region or element is the fix when a model such as Claude Sonnet 5.5 isn't magnifying details as you expect. Items like sidebar file names, line numbers, tab titles and button labels can be illegible at default screenshot resolution. The Claude API computer use action that reads them at full resolution is `zoom`.